`stop_details` needs a null guard in Claude Managed Agents code, because its value is `null` for each turn that wasn't refused. The guard prevents an error but doesn't decide the outcome: a refusal can show in `stop_reason.type` alone, so `null` details still call for that second comparison. A Python version working on parsed JSON, where `null` becomes `None`:

```python
def is_refusal(stop_reason, stop_details):
    details_type = stop_details["type"] if stop_details is not None else None
    return "refusal" in (stop_reason["type"], details_type)
```